A DevOps lead named Aisha expects Claude Code to ignore her team's local policy file, since the company's console policy outranks it. She is surprised that the file's sandbox network lock is still in force.

Some Claude Code managed settings keys are cross-source keys: Claude Code reads them from every admin source, whichever source ranks highest. Examples are the sandbox locks, `forceRemoteSettingsRefresh`, and the per-variable `env` merge. This holds under both values of `managedSourcesBehavior`, the default `"first-wins"` and `"merge"`.

Admin sources are remote settings, MDM or OS-level policy, and managed settings files. The user-writable HKCU registry is excluded.

Aisha's `managed-settings.json` contains:

```json
{ "sandbox": { "network": { "allowManagedDomainsOnly": true } } }
```

A `true` for `sandbox.network.allowManagedDomainsOnly` in any admin source turns that lock on, so her lower-ranked file still counts.